**Before installing a Claude Code mod, I'd like to see what it registers and whether it might grab my Enter key. Someone told me `claude plugin validate` shows both. True?**

True, as of Claude Code 2.1.333, which improved the command in two ways. First, it lists the names that a mod (plugin code that calls Claude Code through `$`) spells at its `$.command.register`, `$.tool.register` and `$.agent.register` calls. Second, it lists mods whose `ui.key` hook may take Enter in the prompt box. `ui.key` is the mod event through which a hook can pass on or take a pressed key in the terminal. The listing says a hook may take Enter, which is a possibility and not a certainty.